**Finding out who invoked a computer action in the Claude API**

A call to a computer action in the Claude API's beta Messages interface can have one of two origins: the model made the call directly, or a server tool made it on the model's behalf. Blocks with `toolset_name: "computer"`, such as `BetaComputerKeyToolUseBlock` or `BetaComputerLeftClickDragToolUseBlock`, can record which of these parties it was. That information sits in the field named `caller`, which is not required and whose type is `BetaToolUseCaller`.

```
BetaComputerKeyToolUseBlock
  name: "key"
  toolset_name: "computer"
  caller: optional BetaToolUseCaller
```